An edit to an agent that yields no new version sends no webhook in Claude Managed Agents (beta), because `agent.updated` is reserved for newly published versions. Creating, archiving and permanently deleting an agent are reported as `agent.created`, `agent.archived` and `agent.deleted`. All four concern the agent as a resource in your workspace, a separate matter from the agent events seen on a session's event stream.